Comparing what each ad platform costs with what it brings in means placing its spend beside the leads, deals and won revenue credited to it, where the attribution is the CRM's own. Cost per lead and return on ad spend complete the view. In the Windsor.ai for CRM & Pipeline plugin for Claude, this command produces it:

```
/ad-spend-to-revenue
```